"12-Factor Agents: Patterns of reliable LLM applications" is a guide that Dexter Horthy of HumanLayer published in April 2025. It synthesized his team's experience building production agent systems and highlighted best practices for the emergent discipline of context engineering. According to Anthropic's November 2025 article on Y Combinator startups that built with Claude Code, the guide went viral.